**Questions teams ask when planning an Inference hooks server**

*We want transcripts but have no rules to apply. Is an Inference hooks server still useful?*

Yes, provided you are a Claude Enterprise organization, since no other kind has the feature. An AI security server is the HTTPS service that receives a signed `POST` with the conversation transcript for each governed request. Nothing obliges it to deny. It can return `{"action": "allow"}` without conditions and save the frame once the response has gone out, which gives you real-time capture with no policing.

*How does that compare with the Compliance API?*

The direction differs. Your system polls the Compliance API, whereas Anthropic pushes frames to an always-allow server. The archiving server is the push-based alternative to that polling.

*If we later begin denying requests, what does a blocked user see?*

They see the `deny_reason` text that your server returned. It is cut off at 500 characters, so check the length of any message you assemble from templates.

*Can we pass along the code our scanner produced?*

Avoid it. Something like `DET-09` means nothing outside your team. Address the end user and say what needs to change, for instance: "This message includes a private key. Remove it and try again."

*Does an error response from our server count as a deny?*

No. Non-200 statuses, timeouts, unparseable or oversized bodies and unreachable endpoints are webhook failures, and a webhook failure never becomes a deny. The organization's failure handling setting determines whether the request is blocked or goes ahead uninspected.